# Reference: anatomy of the `/research-synthesis` report template

Anthropic's Design plugin (repository anthropics/knowledge-work-plugins) includes a research-synthesis skill whose output is a Markdown report with a fixed shape.

**Header.** The report opens with the facts of the study:

```markdown
## Research Synthesis: [Study Name]
**Method:** [Interviews / Survey / Usability Test] | **Participants:** [X]
**Date:** [Date range] | **Researcher:** [Name]
```

**Executive Summary.** Key findings are given in an overview of 3-4 sentences.

**Key Themes.** Each numbered theme repeats one format. Prevalence counts the participants as X of Y, and Summary describes the theme. Supporting Evidence lists direct quotes tagged with a participant number (P[X]), and Implication explains what the theme means for the product.

**Insights → Opportunities.** A table pairs what was learned with what could be done and rates each row:

```markdown
| Insight | Opportunity | Impact | Effort |
|---|---|---|---|
| [What we learned] | [What we could do] | High/Med/Low | High/Med/Low |
```

**User Segments Identified.** A second table describes groups of users, with size as a rough percentage:

```markdown
| Segment | Characteristics | Needs | Size |
|---|---|---|---|
| [Name] | [Description] | [Key needs] | [Rough %] |
```

**Closing sections.** Recommendations, Questions for Further Research and Methodology Notes come last, in that order.

The template expresses quantity in three ways: themes use a participant count, opportunities use a three-level rating for impact and for effort, and segments use an approximate percentage.